**Q: Which HubSpot contacts does lead-triage pull, and what if HubSpot is down?**

A: The lead-triage skill in Anthropic's small-business plugin fetches contacts whose `lifecyclestage` is `Lead` or `MQL` and whose `hs_lead_status` is not `Unqualified`. The fields it requests are listed in the skill's file reference/hubspot-scoring.md.

An unavailable HubSpot does not end the run. Whether HubSpot is not installed, not connected or returning errors, the skill tells Claude not to stop. Claude is to say plainly that HubSpot is unavailable, ask the owner for a CSV export or a rough pasted list of leads, and score that list instead.